For a newsroom's headline-and-summary tool, an engineer is building a dashboard that sorts Claude's replies into finished, cut off and declined. The first version inspects the last character of each reply for a period.

Each Claude API response already reports this. Its `stop_reason` field indicates why the model stopped generating, and the Python SDK exposes it as `response.stop_reason`. The values are:

| Value | Meaning |
|---|---|
| `end_turn` | The response finished naturally |
| `max_tokens` | The `max_tokens` limit was hit |
| `stop_sequence` | A custom stop sequence was hit |
| `tool_use` | Claude wants to call a tool |
| `pause_turn` | The model paused and can be resumed |
| `refusal` | Claude refused for safety reasons |
| `schema_enforcement_failed` | The output never matched the schema |

The dashboard can group replies by these seven values and drop the punctuation check. For a `refusal`, the response also carries a `stop_details` object.